**`unavailable`, `execution_time_exceeded`, `invalid_tool_input`, `too_many_requests`**

These are the error codes that both sub-tools of the Claude API code execution tool, `bash_code_execution` for shell commands and `text_editor_code_execution` for files, can return. `unavailable` means the tool is temporarily unavailable. `execution_time_exceeded` means the call went beyond the maximum execution time. `invalid_tool_input` means the tool was given invalid parameters. `too_many_requests` means the rate limit for tool usage was exceeded.